Half a second is the low end and 8 seconds the high end of the exponential backoff that a Claude SDK applies between attempts. That range is used only when the failed response does not state a wait of its own through `retry-after`. A hand-written HTTP client for the Claude API needs four things to do the same work: obey `x-should-retry`, obey `retry-after`, back off between attempts, and stop at a retry limit.